**Wide stalls and narrow stalls in eval hill-climbing: a comparison**

An eval hill-climb (the `/claude-api hillclimb` workflow) improves a Claude-powered app in rounds: run a fixed eval, read the failures, change the artifact being tuned, and run again. Each round, an analyzer reads failing transcripts and names the single behavior that most often costs the grade. When the test score stays inside the noise band for two or three consecutive rounds, one round is spent sorting the remaining train-split failures into buckets by root cause. That sorting can reveal two very different shapes.

| | Wide stall (long tail) | Narrow stall (mid-run grader drift) |
|---|---|---|
| Appearance | Many small buckets, each costing one or two cases | One feature stays flat whatever content is added |
| Why it was missed | The analyzer works worst-bucket-first, so the small buckets never reach the front of the queue | A bad rubric produces no implausible score jump to draw attention |
| Likely cause | The artifact says nothing about these dimensions | The rubric is subtly wrong for that feature, or its canonical answer is stale |
| Trigger for action | About a dozen dimensions, each with <=2 failures, none covered in the artifact | The bucket has resisted three rounds of content that looks correct |
| Response | A one-shot breadth pass | Re-read the bucket's rubric before writing round four |

A wide stall calls for more content. In the breadth pass, minimal coverage for every uncovered dimension is drafted in parallel, and all the drafts are applied together. Both conditions must hold: small buckets that the artifact already covers do not qualify.

A narrow stall calls for inspecting the grader. If that inspection ends in a rubric edit, everything is re-graded and the size of the shift is measured.